# How to submit a Cyber Verification Program application

Anthropic's Cyber Verification Program (CVP) lets verified security professionals use Claude for advanced security work with fewer interruptions from cyber safeguards. It is available on paid Claude plans (Pro, Max, Ultra, Team and Enterprise), in Claude Console with billing set up, and through linked cloud accounts and third-party platforms. Submission locks the application, so do your checking first.

**1. Confirm the tier you can apply for.** CVP has three access tiers: Defense Access, Red Team Access and Specialized Access. Claude Console and Claude Enterprise organizations can apply for any of them. Pro, Max, Ultra and Team plans are eligible for Defense Access, which is also the tier open to individuals such as independent researchers, open-source maintainers and bug bounty hunters.

**2. Review every answer while you can still change it.** You may reread and edit your responses up to the moment you submit.

**3. Submit only when the answers are final.** After submission you have no way to edit the application, and you cannot cancel it either. A mistake that you notice afterward stays in the submitted version.

**4. Save a copy.** Open the program page in the Verification Portal (portal.anthropic.com/programs) and download the PDF. It contains your application and the terms.

**5. If you are not approved, wait before trying again.** You can reapply after seven days. Step 2 applies to the new attempt as well: its answers are editable only until you submit them.